Traffic to a language-learning app has grown, so its developer is adding a node pool on Azure Kubernetes Service (AKS) for agents that generate exercises. The agents run on self-hosted Claude Managed Agents in the `gateway` egress mode.

Watch for LocalDNS, a DNS proxy on each node that AKS might turn on automatically. In `closed` and `gateway` modes, a sandbox that can reach it doesn't start, so it must be off in every pool that can run sandboxes or the egress gateway.

Save Microsoft's LocalDNS configuration template as `localdns.json` and set its top-level `mode` to `Disabled`. For the new pool, pass `--localdns-config ./localdns.json` to `az aks nodepool add`. An existing pool with LocalDNS on takes an update:

```bash
az aks nodepool update --resource-group my-group --cluster-name my-cluster --name mypool \
  --localdns-config ./localdns.json
```

The update reimages the pool's nodes, which stops running commands but keeps `/workspace` files.